**Q: What does Anthropic say an investment firm gets out of using Claude in compliance and legal?**

Anthropic's guide "The AI investment firm" states the outcome in three parts. Compliance officers "can focus on deciding cases instead of assembling them". Counsel can spend more of their time on negotiation. And the firm has a record of its AI use. These are Anthropic's claims, and they follow the workflows in the guide: Claude drafts close-or-escalate recommendations for surveillance alerts, it checks agreements against the firm's playbook and drafts redlines, and the firm captures prompts and responses in its compliance archive.